Malik is bringing up his organization's first Claude Code runner on its own servers. It exits at start, reporting that the proxy `refused the connection (HTTP 403)`.

With the self-hosted Agent Proxy, the first thing to check is whether a device in front of the proxy refused the Claude Code self-hosted runner. If no such device did, Malik should contact his Anthropic account team, because his organization's compliance settings may not allow the proxy.

The status code in the message matters, since a similar line points elsewhere. If the runner exits at start and the proxy `refused the connection (HTTP 503)`, he should instead check the causes of the `proxy unavailable` error that appears on requests through the Agent Proxy.